# The Anthropic Java SDK: an introduction

The Anthropic Java SDK is the library through which a Java application reaches the Claude API. Requests are assembled with the builder pattern: you call a `builder()` method, chain one setter per field, and finish with `build()`. The library supports synchronous operations as well as asynchronous ones.

Java 8 is the minimum version. An application on an older supported JDK and one on JDK 25 make exactly the same API calls.

A Gradle project pulls in the library with one line:

```kotlin
implementation("com.anthropic:anthropic-java:3.27.0")
```

A first program needs five types. Two concern the client: `AnthropicClient` is the type you hold and call, and `AnthropicOkHttpClient` is what you use to create it. The other three live in `com.anthropic.models.messages`: `MessageCreateParams` describes the request, `Model` supplies model constants, and `Message` holds the response.

```java
import com.anthropic.client.AnthropicClient;
import com.anthropic.client.okhttp.AnthropicOkHttpClient;
import com.anthropic.models.messages.Message;
import com.anthropic.models.messages.MessageCreateParams;
import com.anthropic.models.messages.Model;
```

The builder style is easiest to see in a request. Here it sets a token limit, adds a user message and selects a model, and the finished parameters then go to the messages service:

```java
AnthropicClient client = AnthropicOkHttpClient.fromEnv();

MessageCreateParams params = MessageCreateParams.builder()
    .maxTokens(1024L)
    .addUserMessage("Hello, Claude")
    .model(Model.CLAUDE_OPUS_5_6)
    .build();

Message message = client.messages().create(params);
```

Note that the value passed to `maxTokens` is written as a long literal, `1024L`, and that `create` hands back a `Message`.